Microsoft Foundry and the Claude API both offer Claude Haiku 5.5, and they are two of the seven platforms that support it. The model ID is identical on the pair:

```
claude-haiku-5-5
```

The other five platforms are Amazon Bedrock, Amazon Bedrock (bedrock-runtime), Claude Platform on AWS, Claude Models on Google Cloud (Google managed), and Claude Models on Google Cloud (Anthropic managed).